Keeping a high token ceiling while still receiving one whole message is possible in the Anthropic TypeScript SDK. With no `timeout` set, a non-streaming Messages call whose `max_tokens` is over 21,333 gets rejected with an `AnthropicError`. Swap that call for the streaming helper and wait for the finished result:

```typescript
// Before: const message = await client.messages.create(params);
const message = await client.messages.stream(params).finalMessage();
```

Here `params` is the same object with `max_tokens`, `messages` and `model`. Streaming is the recommended fix. Applications that want each event in their own hands use `stream: true` in place of `client.messages.stream()` and `finalMessage()`.